The head of research at an investment firm is tired of AI reports with invented or badly formatted references. She wants numbers from a company doing similar work before she tries a fix.

Endex, which uses Claude to power an Autonomous Agent for financial firms, reported such numbers in Anthropic's June 23, 2025 announcement of Citations, an API feature that has Claude cite passages from supplied documents. CEO Tarun Amasa said: "With Anthropic's Citations, we reduced source hallucinations and formatting issues from 10% to 0% and saw a 20% increase in references per response." He said this removed the need for elaborate prompt engineering around references and improved Endex's accuracy when conducting complex, multi-stage financial research. These figures are Endex's own results, as stated by its CEO.